A parcel-locker startup talks to Claude Managed Agents through its own thin HTTP wrapper instead of an SDK. While adding a team of helper agents, the developer wonders whether the newer team format needs some extra opt-in, and considers trying header values until one works.

Outside Amazon Bedrock, the `multiagent_20261001` type needs the `managed-agents-2026-04-01` beta header, and multiagent sessions call for no additional one. The wrapper has to send it. The SDK sets it automatically on all `client.beta.agents.*` and `client.beta.sessions.*` calls, so this Python call needs no header code:

```python
agent = client.beta.agents.create(
    name="Locker operations lead",
    model="claude-opus-5-6",
    system="For checks across many lockers, start a workflow run.",
    multiagent={"type": "multiagent_20261001", "workflows": {"type": "enabled"}},
)
```

If the API rejects the type, the right step is to surface the error and leave the beta headers unchanged. On Bedrock, `multiagent` accepts only the `coordinator` type.